# Pre-flight checklist before a first Python request to Claude Managed Agents on Amazon Bedrock

Claude Managed Agents is in beta on Amazon Bedrock. Run through these checks on a machine that has previously been used for Claude in Amazon Bedrock (`bedrock-mantle`), since leftovers from that setup don't transfer.

- [ ] **No bearer token is in use.** Bearer tokens for Claude in Amazon Bedrock don't work with Claude Managed Agents. Remove the variable so that the client signs requests with your AWS credentials:

  ```bash
  unset AWS_BEARER_TOKEN_BEDROCK
  ```

- [ ] **The signing credentials belong to an IAM role.** Requests should be signed with a role's credentials.

- [ ] **`AWS_REGION` is set.** Its value must be a region where Claude Managed Agents is available.

- [ ] **The right client is constructed.** The SDK reaches Claude Managed Agents through a different client from the `bedrock-mantle` one. In Python:

  ```python
  from anthropic import AnthropicBedrock

  client = AnthropicBedrock()
  ```

  The constructor needs no credential arguments here, because the client looks them up through the default AWS credential chain. Its Claude Managed Agents traffic goes to `https://bedrock.{region}.amazonaws.com/anthropic`.

- [ ] **No model IDs were copied over.** The IDs used for Claude in Amazon Bedrock fail to work with Claude Managed Agents, just as the tokens do.

- [ ] **Only the three supported resources are referenced.** On Amazon Bedrock the SDK supports agents, sessions and memory stores. Python code reaches them as `client.beta.agents`, `client.beta.sessions` and `client.beta.memory_stores`. A TypeScript project spells the last one `client.beta.memoryStores`. Where a general Claude Managed Agents guide shows another name, these names are the ones to use.